Checklist items in a camping trip planner were supposed to tick onto the screen one by one as Claude Opus 5.6 generated them. Instead, the entire packing list pops in together, as do the difficulty label and the start date. The developer suspects a buffering proxy.

The schema explains it. When JSON outputs (`output_config.format`, part of structured outputs on the Claude API) are streamed, they come one key and value at a time, and certain values can be sent complete:

- a list of strings or numbers, like the packing list
- a string that has `enum`, `const`, `format` or `pattern`, like the difficulty label and the date

Rendering code should accept these values whole and add any item-by-item animation on the client. Long unconstrained strings usually arrive word by word after 200 bytes, except on Amazon Bedrock and Claude Models on Google Cloud (Google managed), where they can also come whole.